A chess coaching app normally talks to students through Claude Haiku 5.5 and retries on Claude Haiku 4.5 when a call fails. Before shipping the retry path, the developer starts writing a filter to scrub the newer model's reasoning out of the history, fearing the older model will reject the request.

No rejection happens. The reasoning lives in thinking blocks, the content blocks of type `thinking`. Claude Haiku 4.5 can't read thinking blocks produced by Claude Haiku 5.5, so the API drops them from requests to Claude Haiku 4.5 and returns no error.

The retry path should keep sending the whole conversation history with `model` set to `claude-haiku-4-5`. The developer should expect Claude Haiku 4.5 to answer without that earlier reasoning. The opposite switch, from Claude Haiku 4.5 to Claude Haiku 5.5, keeps the conversation's reasoning.